**Q: I'm new to evals. When I run the end-to-end test in the Claude Cookbook RAG guide, will I see progress, and how slow is it?**

You will. The end-to-end evaluation in the July 2024 "Retrieval augmented generation" guide works through 100 questions and prints a running accuracy along the way. The recorded summary-indexing run printed this after the first ten:

```
Processed 10/100 questions. Current Accuracy: 0.8000
```

Early in that run, the average pace was about 4.5 to 6 seconds per question. Those figures came from Claude 3 Haiku generating answers and Claude 3.5 Sonnet judging them, so your numbers on current models will differ. A full run may hit rate limits depending on your usage tier, and you can skip it to conserve tokens.